For a music service's playlist helper on `claude-sonnet-5`, a developer is writing input validation. Reordering songs, hovering over artists and choosing a genre all point at something, and she assumes they all point the same way.

The browser use tool (`browser_toolset_20260801`) on the Claude API splits these members into three groups by `target` shape, where a coordinate is a viewport pixel position and a ref is an element reference such as `ref_2`:

- Either shape: `left_click`, `right_click`, `middle_click`, `double_click`, `triple_click`, `hover`.
- Coordinates only: `left_click_drag` (both `from` and `target`), `left_mouse_down`, `left_mouse_up`, `mouse_move`, `scroll`.
- Refs only: `scroll_to`, `form_input`, `file_upload`.

Dragging a song therefore has an input like this:

```json
{
  "from": { "type": "coordinate", "x": 240, "y": 310 },
  "target": { "type": "coordinate", "x": 240, "y": 470 }
}
```

`file_upload` should stay disabled unless the task needs it.